Sofia maintains a warranty-lookup agent on the Claude API and is about to add hard limits. She has picked round numbers that feel safe: a number of seconds, a number of model calls, and a token ceiling. She has logs of past runs but hasn't opened them.

Those logs are the test to run first. A timeout, a turn cap (a limit on model calls in the loop) and `max_tokens` are all stops, enforced by her code or by the API, and a stop cuts a task off. Before setting any of them, she should count how often each would have fired on her recorded tasks: how many ran longer than the timeout, the most calls any task took, and how many calls reached the `max_tokens` value. Every task that would have tripped a stop would have ended with no answer, so the counts show what each limit would cost.